Memory stores in Claude Managed Agents have three limits: 100kB per memory, 10,000 memories per store and 8 stores per session. Their access mode defaults to `read_write`, which lets the agent update the store across runs and is the usual choice for state that accumulates. The launch-your-agent skill's API reference advises using the other mode, `read_only`, only for reference material the agent shouldn't modify.